Platform support for streaming thinking summaries, where a request sets `display` to `"summarized"` and streams a summary of Claude's thinking before the answer, is marked stable on seven platforms:

- Claude API
- Amazon Bedrock
- Amazon Bedrock (bedrock-runtime)
- Claude Platform on AWS
- Claude Models on Google Cloud (Anthropic managed)
- Claude Models on Google Cloud (Google managed)
- Microsoft Foundry

The request also has to use a supported model, such as `claude-opus-5-6` or `claude-sonnet-4-6`.